**Q: Does Claude get its own admin-level login to BambooHR when someone connects it?**

No. The BambooHR listing in the Claude marketplace states: "Every request runs as the BambooHR user who connected and operates under that account's access." The identity behind a request is the person who made the connection, and the access in effect is whatever that person's BambooHR account has. Because the statement covers every request, it applies to reads such as looking up an employee record or running a report, and equally to actions such as approving a time off request or creating a goal.